`<chart-version>`, `<chart-digest>`, `<gateway-digest>` and `<client-digest>` are placeholders in the commands for upgrading an MCP tunnel in Claude Enterprise. Their real values are the chart version plus the digests of the Helm chart, the `tunnel-gateway` image and the `tunnel-client` image, and every digest starts with `sha256:`. Fill them in from the MCP tunnel releases page, in the verification command and in all later steps. Don't read them from the registry, because older signed releases also pass the signature check.